If a Claude API message thread fails with a 400 error as soon as you turn on automatic summarizing, check the `model` value. Claude Sonnet 4.5, Claude Haiku 4.5, and Claude Opus 4.5 lack support for the feature, so any thread request that asks for it on them is rejected. A model such as `claude-opus-5-6` accepts it. The feature is threshold compaction, a beta that you enable with the `compact-2026-01-12` header and the `compact_20260112` edit.